A language-learning app grades students' short essays with Claude, and its developer wants to switch to a newer model. She held off until she could measure the effect, so she built a test set and scored the current setup first. The app still runs on the old model.

She used `/claude-api build-eval`, the claude-api skill command that produces an eval: input examples, a way to run the app on them, and a way to grade the outputs. When an eval was built for a move to a newer model that has not yet been made, the next step is the migration workflow:

```
/claude-api migrate
```

That command is the workflow for moving a Claude app to a newer model. Committing the eval keeps it available, so she can rerun it on the new model and compare the result with her baseline score.